Priya maintains an open-source scheduling library. The file that tells coding agents how to work in her repository has swollen over two years of contributors adding notes, and she wants it cut down. She also has a second, newer repository with no such file yet.

MSApps Agents MD Optimizer, a plugin listed in the Claude marketplace, covers both jobs. Its listing says it audits bloated agent-instruction files, meaning CLAUDE.md, AGENTS.md, and their variants, and rewrites them lean. It can also author a new file from scratch, following what the listing calls the 200-line "recipe book" principle.

Priya can get it from the "Add to Claude" link on the plugin's marketplace page. The audit and rewrite apply to her overgrown file, and the from-scratch authoring applies to the new repository.